**Where's the blocking client in Anthropic's Rust SDK? My script has a plain `fn main()`.**

No blocking client exists: the Anthropic Rust SDK, currently in beta, is async only. Add the tokio async runtime next to the SDK, with its `macros` and `rt-multi-thread` features:

```bash
cargo add anthropic
cargo add tokio --features macros,rt-multi-thread
```

Then turn your entry point into an async function. Returning `anthropic::Result<()>` lets you use `?` on SDK calls, and the function finishes with `Ok(())`:

```rust
use anthropic::Client;

#[tokio::main]
async fn main() -> anthropic::Result<()> {
    let client = Client::from_env()?;
    // await Claude API calls on `client` here
    Ok(())
}
```

The SDK also needs Rust 1.94.1 or later and a C compiler.